Pages loaded with CSS could use up the content budget in Claude Code before any of the actual text was reached. Version 2.1.105 fixed that by removing what sits inside `<style>` and `<script>` tags from fetched pages. The stripping was added as an improvement to `WebFetch`.